**`gen_ai.operation.name` and `gen_ai.provider.name` on Anthropic SDK spans**

`gen_ai.operation.name=chat` and `gen_ai.provider.name=anthropic` are attributes that the Anthropic Python SDK puts on the OpenTelemetry span for a Messages API call. A span is one timed step with key-value attributes. These two come from the OpenTelemetry GenAI semantic conventions, and observability backends use them to recognize an LLM call. The same span also holds standard HTTP client attributes: `http.request.method`, `http.route`, `http.response.status_code`, `url.full`, and the other `url.*` and `server.*` attributes. SDK tracing is in beta, so span names and attributes can change between versions.